`--base-url` overrides the API host for a command of the Anthropic CLI (`ant`), the tool that exposes Claude API resources as shell subcommands. It belongs to the CLI's global flags, alongside `--format` and `--debug`. The environment variable `ANTHROPIC_BASE_URL` is the other way to override the host. This example names the host explicitly:

```sh
ant models list --format json --base-url https://api.anthropic.com
```